`Anthropic-Version: 2026-10-21` is one of the request headers in the example output of `ant --debug beta:agents list`. The command lists agents, a beta resource of the Claude API, through the `ant` CLI. In the printed request the version header sits between the beta header and the redacted authorization header:

```text
Anthropic-Beta: managed-agents-2026-04-01
Anthropic-Version: 2026-10-21
Authorization: Bearer <REDACTED>
```